**Do I need a special beta header for Managed Agents budgets? And which Python SDK version?**

No separate header is required. Session budgets, the per-session spend caps in Claude Managed Agents, use the standard `managed-agents-2026-04-01` beta header. The thing to check is your SDK version: in Python, the `budget` parameter and the cost fields on `session.usage` require `anthropic>=0.121.0`. Upgrade with `pip install -U "anthropic>=0.121.0"`, then pass the header through `betas` on each Managed Agents call, such as `client.beta.sessions.create`:

```python
import anthropic

BETAS = ["managed-agents-2026-04-01"]
client = anthropic.Anthropic()
```